Claude in Microsoft Foundry opened Claude models to Azure customers on November 18, 2025. Two traits defined how customers accessed the models at launch. Billing went through Azure, and authentication used OAuth. Anthropic also stated that the offering gave access to the full Messages API.